**Six gateway decisions that depend on IdP groups**

Six things in a Claude apps gateway deployment rely on group names, so those groups must survive any reduction of the identity provider's groups claim. Permission to sign in comes from `oidc.allowed_groups`. Calling the admin API with a gateway session depends on `admin.admin_groups`. Policy selection uses `match.groups` in `managed.policies`. The upstreams that serve a developer follow `groups` on each upstream. Group spending limits are matched through `rbac_group` spend caps. The group under which a developer's spend gets logged is named by `attributionProject` in Claude Code settings.